# Worked Example: Refining a Nonprofit's AI Policy with Claude

An operations director at a nonprofit has followed Claude Academy's "Generate an AI policy" use case and now holds a draft AI usage policy, the document that governs staff use of AI tools. Two jobs remain: deciding how the policy will be updated and preparing to present it to staff.

**Reviewing the update schedule.** The director finds that Claude's draft already contains an annual review schedule. She keeps it, but she also wants specific events to prompt an earlier look. Such events are called triggers, and she uses the four that Claude Academy recommends: adopting a new AI tool, a violation of the policy, a change in regulations, and guidance from the sector.

**Making the triggers formal.** Because she wants interim updates written into the policy itself, she asks Claude for a dedicated section:

> "Keep the annual review. Add a 'Policy Amendment Process' section with triggers for interim updates: when we adopt new AI tools, after policy violations, when regulations change, or based on sector guidance."

Under this arrangement, bringing in a new AI tool midyear would set off an update at that point, and the yearly review would still take place on schedule.

**Planning the staff session.** For the presentation, the director follows the recommendation to lead with what staff can do. Her agenda has two parts:

1. Approved uses of AI tools: donor communications, grant research and administrative tasks
2. Restrictions on AI use

Staff hear the permitted work first and the limits afterward.